**`ClaudeSDKClient` and `continue: true` for multi-turn chat (Claude Agent SDK)**

`ClaudeSDKClient` in Python and `continue: true` in TypeScript are the Claude Agent SDK's tools for a multi-turn chat that runs within a single process. With either one, the SDK tracks the session (the agent's accumulated conversation history) across calls, so your code never handles a session ID. In TypeScript, the option goes on each `query()` call after the first:

```typescript
import { query } from "@anthropic-ai/claude-agent-sdk";

for await (const message of query({
  prompt: "Now refactor it to use JWT",
  options: {
    continue: true,
    allowedTools: ["Read", "Edit", "Write", "Glob", "Grep"]
  }
})) {
  if (message.type === "result" && message.subtype === "success") {
    console.log(message.result);
  }
}
```